**MCP prompts in Claude Code**

MCP prompts are prompts that a Model Context Protocol server exposes. Claude Code makes them available as commands in your session. Type `/` to see the commands available to you; the list includes the ones that come from MCP servers. A server named `anthropic-skills` is an exception, and its prompts don't appear because the name is reserved.